**Our Standard/Premium seats have just been switched to Claude Enterprise seats. How do I confirm that it all came through properly?**

Run four checks:

1. In Organization settings → Billing, see whether the number of Claude Enterprise seats is what you expected.
2. In Organization settings → Members, pick a sample of users and confirm that each holds the Claude Enterprise seat.
3. In Organization settings → Usage, verify that both the org-level spend cap and the individual caps carried over.
4. If you provision users from your identity provider through SCIM and have group mappings enabled, make sure the group assignments reference the new seat type.

The fourth check applies only to organizations that use SCIM with group mappings turned on.